**Worked example: an approval step with MCP Tasks**

A Model Context Protocol server offers a release tool that runs for several minutes and pauses for a person's approval. The client and the server have both opted in to the MCP Tasks extension, which replaces a blocking response with a durable handle called a task.

1. **The client sends `tools/call`.** The server judges the request to be long-running and durably creates the task first. Only then does it respond, with `resultType: "task"` and a `Task` object holding a unique `taskId`, an initial status, `ttlMs`, and `pollIntervalMs`.

2. **The status is `working`.** Calls to `tasks/get` show that the operation is in progress.

3. **The status becomes `input_required`.** The server needs the approval before it can continue. The client reads the `inputRequests` map and presents the request to the user. In other workflows a client may present such requests to the model.

4. **The client submits the answer through `tasks/update`.** The server accepts `inputResponses` whose keys match outstanding `inputRequests`, and it acknowledges with an empty result. If the client sent the same approval again, the server would ignore it, as it ignores any response for an already-satisfied or unknown key.

5. **The status returns to `working`, then reaches `completed`.** The final output is in the `result` field.

Two other endings were possible. A JSON-RPC error during execution would have produced `failed`, with details in the `error` field. A cancellation could have produced `cancelled`, though cancellation is not always honored.